**Who runs a custom calculator tool**

With the custom calculator in the April 3, 2024 Claude Cookbook recipe, Claude does not execute the tool. Its response through the Claude API names a tool and supplies input, and the Python application must do the work. Matching the name `calculator` to the local arithmetic function `calculate`, and handing it `tool_input["expression"]`, is the job of a small function called `process_tool_call`.

```python
def process_tool_call(tool_name, tool_input):
    if tool_name == "calculator":
        return calculate(tool_input["expression"])

tool_result = process_tool_call(tool_name, tool_input)
```